Keeping the files of a session that no longer exists takes action before an upgrade, not after it. In self-hosted Claude Managed Agents on Kubernetes, sessions that someone deleted, or that a restore lost, can have their storage removed for good by an upgrade from 0.16.0 or earlier. Use whatever Kubernetes tools you already have to save what you need, and do it before the old release stops. The storage in question is each session's `/workspace` volume.